Between three and five specific points of difference is the count a sales team should list when showing how its product or approach departs from a rival's. Naming a difference is only the first part of each entry, since every one also needs the reason a customer should care and proof behind it. That is the format of the "Our Differentiators" section on the one-page competitive battlecard described by the competitive-brief skill in Anthropic's marketing plugin.